**Q: Which Compliance API update means Claude Science was enabled or disabled org-wide?**

That is `claude_science_enabled`. In the Claude Compliance API activity feed (`GET /v1/compliance/activities`), it appears in the `updates` array of a `ClaudeOrganizationSettingsUpdated` activity and records a change to the setting that turns the standalone Claude Science desktop app on or off for the organization. Its `current_value` and `previous_value` are optional and hold a boolean or null.

```json
{
  "type": "claude_science_enabled",
  "current_value": true,
  "previous_value": false
}
```

Other settings of the same desktop app have their own update types that also begin with `claude_science_`, such as `claude_science_memory_enabled`, so match the `type` string exactly when you only want the on/off setting.